Finishing a finetuning job on Amazon Bedrock does not by itself make the custom Claude model callable. One step remains between training and sending requests through the Bedrock API: the model has to be hosted. The Claude Cookbook tutorial on finetuning Claude 3 Haiku, published in August 2024, names the required hosting option as Provisioned Throughput in Amazon Bedrock, and invocation becomes possible only after the model is ready there.